Suppose a Bundle in Claude Tag grants read-only access to a repository, and a request adds an entry to `repositories` that would raise that access while sending no `read_only_repositories` field. The beta Claude Tag API refuses such a request with a 400. To see which entries caused it, read the `repositories` array in the error's details, which repeats each one as it was sent and keeps the request's order. The code for this refusal is `repository_read_only`, and its details type is `BetaRepositoryReadOnlyErrorDetails`.